**What should `messages` contain on a follow-up after `max_tokens`?**

*Third continuation of a truncated Claude answer. Do I keep stacking partial replies and "continue" prompts onto the history?*

No stacking is needed. A common pattern for the Claude Messages API rebuilds the list on each attempt with exactly three entries: the original prompt, one `assistant` message with all the text gathered so far, and a request to go on. In Python:

```python
messages = [
    {"role": "user", "content": prompt},
    {"role": "assistant", "content": full_response},
    {"role": "user", "content": "Please continue from where you left off."},
]
```

`full_response` is the running concatenation of every reply's text. This approach can drop text when the request enables Resumable Messages (beta), because `content` then leaves out the incomplete block. In that case, use the feature's own steps for resuming a turn.